**Side by side: who answers the search call?**

Claude API tool search comes in two arrangements on supported models such as `claude-opus-4-8`. Anthropic's built-in tool search tool (regex or BM25) runs on the server. A custom search tool runs in your application. Both lead to `tool_reference` blocks, pointers that the API expands into full tool definitions, but your duties differ.

| | Built-in search | Custom search |
|---|---|---|
| Call ID | `srvtoolu_...` | `toolu_...` |
| Who supplies the result | Anthropic's servers | Your code |
| Result block | `tool_search_tool_result` | `tool_result` |
| Reason to pick it | Regex or BM25 matching is enough | You need embedding-based retrieval or semantic search |

With built-in search, you leave the search call alone. On the next request, return the assistant's content exactly as received, keeping the `server_tool_use` and `tool_search_tool_result` blocks. Add a user message with the `tool_result` for the discovered tool, and resend the same `tools` array, which holds the search tool and every deferred definition. A `tool_result` addressed to the `srvtoolu_...` ID gets the request rejected.

With custom search, the call is yours to answer. Reply with a standard `tool_result` whose content array lists the references:

```json
{
  "type": "tool_result",
  "tool_use_id": "toolu_your_tool_id",
  "content": [{ "type": "tool_reference", "tool_name": "discovered_tool_name" }]
}
```

Each name that you return needs a matching definition in the top-level `tools` parameter, normally marked `defer_loading: true` so that it loads only on discovery.

It is tempting to imitate the built-in result block when writing your own search. Don't build one: `tool_search_tool_result` is the server-side format that Anthropic's built-in search uses internally, and client-side implementations always use `tool_result` with `tool_reference` content blocks.